A team might want Claude, working from Slack, to write to its app's GitHub repository while only reading the documentation repository. A Claude Tag Bundle supports this split by keeping two separate lists. A repository granted for writing is readable too, because write access covers reading. In the beta Claude Tag API, open to Claude Enterprise organizations only, writable repositories go in `repositories` and read-only ones go in `read_only_repositories`.